**`error_code()` in the Rust SDK**

`error_code()` is the method that a Rust program calls on an API error when the Claude Admin API refuses an External Storage request. An External Storage is Anthropic's record of a customer-owned bucket in Enterprise Frontier Safeguards, a beta feature. Rust needs this method because the text of its error doesn't hold the response body. The Python, TypeScript, C#, Go, Java, PHP and Ruby SDKs work differently: a refused call fails with an error whose text holds the whole body, and the code appears there as `error.details.error_code`.